**I manage paid search and social for a retailer and want one per-product view across Google, Microsoft and Meta. Can Windsor.ai for Shopping Feeds produce that, and what period does it cover?**

It can, through a command in the Windsor.ai for Shopping Feeds plugin for Claude:

```
/product-performance
```

The window is the last 30 days. For each product, you get spend, clicks, conversion value and ROAS (return on ad spend). The channels covered are Google Ads Shopping and Performance Max, Microsoft Ads Shopping and Meta Ads catalog ads. Free listing clicks are reported along with those paid figures.